Months ago, an analytics team built an eval for their Claude-powered natural-language-to-SQL helper, and their dashboards already read from its output folder. Now they want to improve the score round by round and wonder whether the folder must be torn up first.

It can stay. Eval hill-climbing (run the eval, read failures, change the codebase, rerun) keeps an existing results directory and file layout from a prior eval. The default `.claude/hillclimb/<flow>/` layout is meant for starting fresh.

One condition applies. Each run has to produce four things per case: the full transcript, `model`, `usage` and the grade dict. All of them must come from the same model call. If the team's script grades one response and then calls Claude again to save a transcript, the layout doesn't yet meet that condition, and the script needs fixing before the loop begins.